**Q: Which tools in the LlamaParse plugin for Claude actually process a document? Names, please.**

Seven of the plugin's tools are for document processing:

- `parseFile`
- `parseWithLiteParse`
- `extractFile`
- `generateExtractionConfig`
- `classifyFile`
- `splitFile`
- `estimateFileComplexity`

Several of these names echo capabilities described in the LlamaParse marketplace listing: parsing whole documents into markdown, JSON, or HTML, extracting defined schemas, classifying documents into known types, and splitting pages into pre-defined sections. The name `parseWithLiteParse` refers to LiteParse, the open-source parser from the makers of LlamaParse. Using the plugin requires a LlamaParse account.